Which API methods may a Zoom General App call? The answer is set by a part of its configuration that is restricted to specific resources and that Zoom reviews when the app is submitted. That part is the app's scopes, as the Zoom plugin for Claude explains in its App Types reference, a guide to choosing among Zoom Marketplace app types.